**Q: We archived a workspace that's still listed on our telemetry destination in Terraform. Do I have to clean that up right away, or can it wait?**

A: It can wait until you need to replace the resource. On `anthropic_beta_telemetry_destination` in the Anthropic Terraform provider, an archived workspace that is already in the `workspace_ids` of `workspaces.include` or `workspaces.exclude` can stay on the list. A replacement of the destination fails, however, until you remove that workspace from the configuration.

Going the other way is not allowed: an archived workspace can't be added to `workspace_ids` under either `include` or `exclude`.